Every time a new model ships, an engineering manager reruns the same easy prompts and learns little from them. He wonders how a more experienced evaluator approaches a release.

Yusuke Kaji, General Manager of AI for Business at Rakuten, described his approach in Anthropic's July 2026 article about the company. He likened testing a new model to embarking on a "new quest." His team deliberately sets harder work: "The way a good leader prepares stretch goals for their people, we prepare stretch tasks for a new Claude," he said, adding, "Maybe Claude is nudging us to stretch, too."

Across nearly a dozen Claude model launches, Kaji watched the work he could hand to an agent keep growing. He first used Claude Code to ship production software, and later built custom Claude Managed Agents for teams across Rakuten.